During code review at a library-catalog software vendor, someone objects that a tool checking Anthropic's signatures proves little if Anthropic's API also tells it which key to believe. `axt-verify` avoids that. It is Anthropic's open-source verifier for the Access Transparency transparency log on Claude Platform (beta), a single Go binary that runs on your own infrastructure.

Each release has one or more of the published log signing keys built in, so it never asks the API which key to trust. The origin, the log's fixed identifying string `axt.anthropic.com/<your organization UUID>`, is derived from the UUID you pass with `--org`, which you take from the Claude Console. Any checkpoint (a signed statement of the log's contents) whose origin line differs is rejected.

Built-in keys have a maintenance consequence: when Anthropic rotates a key, you upgrade on the switch date to the release that carries the new one.